**Q: Claude Code just ended my turn with "API Error: No response from API (waited 3m, then 10m on the retry)". What happened?**

Claude Code sent a streaming request, and no response headers came back before its first-byte deadline, the limit on how long it waits for a response to begin. It aborted the request instead of sitting through the full `API_TIMEOUT_MS` request timeout, then sent it again because the retry budget allowed it. The retry missed its deadline too, so the turn ended. The durations tell you how long each attempt waited: 3 minutes for the first and 10 for the retry. On Amazon Bedrock the message shows one duration, and before v2.1.261 it showed none. With `CLAUDE_CODE_RETRY_WATCHDOG` set, Claude Code keeps retrying instead of ending the turn.